**Q: Does Claude Desktop's one-click sign-in check SCIM membership? And can I point it at one specific IdP?**

It doesn't check. One-click sign-in in Claude Desktop is set with the `loginSsoOrgDomain` device management (MDM) setting, and it doesn't consult the identity provider's SCIM directory, the users and groups synced through SCIM. Someone missing from that directory can therefore reach an identity provider set to "Only people in its SCIM directory", but they're refused after signing in, on a page that says "Access managed by your organization".

To ask for a setting that names one identity provider, contact your account team. This comes up with split domains, where one domain signs in through several identity providers, in beta for parent organizations enrolled in centralized management, on Enterprise plans and Claude Platform.